**Q: My understanding is that Kannan's result stops at Σ₂ᴾ and doesn't reach NP because checking that no small circuit works is a universal statement. Is that how the math-olympiad plugin explains it?**

Yes, that matches the explanation in the math-olympiad plugin's verifier_patterns.md. Its example for Pattern 35, "Count quantifiers before diagonalizing", is the goal "Find an x not computed by any small circuit". Finding x sounds like a plain existence claim, but verifying "no small circuit computes x" is a ∀ (a "for all") over circuits. The diagonalizer therefore lies in Σ₂, not NP. The reference gives this as the reason Kannan's result yields Σ₂ᴾ ⊄ SIZE rather than NP ⊄ SIZE. Writing the diagonalization as a formula and counting the quantifier alternations exposes the extra level.